Lena, a grant writer, tells Claude Cowork, "Use a browser to find the application deadline." Claude replies that her usual browser is offline and carries on. The next day she writes, "Use Claude in Chrome for this," and this time Claude stops and asks a question.

Her organization, on a Team plan, has enabled both the Cowork built-in browser and the Claude in Chrome extension, and her preferred browser in Settings > Cowork is Claude in Chrome. On Team and Enterprise plans, the wording of a request decides the fallback when the preferred browser is unavailable. After a general request for a browser, Claude says the preferred one is offline and continues with the other. After a request naming a specific browser, Claude says it's unavailable and asks before switching.